`client.files` is enough for uploading a file to the Files API and for downloading one, including the inputs and outputs of a Claude Managed Agents (beta) session. The list call filtered to a session with `scope_id` is the one that goes through `client.beta.files`, and it does so only to pass the `managed-agents-2026-04-01` header. That namespace does not add the header automatically, so TypeScript code supplies it as `betas: ["managed-agents-2026-04-01"]`.